Generation in the Claude API can end in seven ways. Claude may finish naturally (`end_turn`), reach the output limit (`max_tokens`), hit a custom stop sequence (`stop_sequence`), ask for a tool call (`tool_use`), pause in a resumable way (`pause_turn`), refuse for safety reasons (`refusal`), or never produce output matching the developer's schema (`schema_enforcement_failed`). An application learns which of these happened from one response field, named `stop_reason`, which TypeScript SDK code reads as `response.stop_reason`.